**Which request to make of Claude in Fibery: a decision guide**

The Fibery plugin gives Claude access to a workspace in Fibery, a modular work platform. Its Claude marketplace listing describes several kinds of request, and the right one depends on the need.

**If the need is an answer,** ask a question the way you would ask a colleague, for example "Which customers asked for the features we shipped last month?" The listing says Claude answers by searching records, documents, comments and activity history. An answer worth keeping can be turned into a live report.

**If the same step keeps recurring,** describe a rule or button in plain words. The listing's examples are creating the onboarding project whenever a deal is won, and assigning a bug and giving it a due date once it turns critical.

**If the output is a document or a batch of changes,** ask Claude to work from the data. According to the listing, it can draft release notes from what shipped this month, write a client update from open tasks, turn meeting notes into assigned tasks, or update a hundred records at once.

**If no view fits the job,** ask for a custom app. The listing says Claude can build one on top of Fibery data, and it offers a step-by-step intake form and "a dashboard your CEO actually reads" as examples. It also states that the data stays in Fibery and keeps its permissions and history.